A language-learning platform finished switching certificate setups on its MCP tunnel in Claude Enterprise, which runs on Kubernetes through Helm. The old default install is gone, and an engineer sees a single tunnel client pod where there used to be two.

The lower number is left over from the certificate option change. While the first and second installs ran together, the second used a `gateway.replicaCount` of `1`. Beside a default install with two, that kept the total within three tunnel clients (pods and hosts), above which one can be refused. With the first install removed, the engineer can raise the second install's `gateway.replicaCount` to the first install's value and apply the change, using the second install's name. This final step is optional and applies to Helm installs.